The Anthropic Terraform project's Individual Contributor License Agreement (CLA) v2.2 applies to a contributor's present and future contributions submitted to Anthropic, PBC. It also contains a commitment from Anthropic in return: the company shall not use those contributions in a way that is contrary to the public benefit or inconsistent with its bylaws. The bylaws that count are the ones in effect at the time of the contribution.